**Getting element references for later browser actions**

A browser action in the Claude Platform's beta Messages API can aim at an element by reference instead of by viewport coordinate, and those references look like [ref_7]. One way to obtain them is to read the page as a structured accessibility tree, either whole or starting from an element named in `ref`. The browser toolset's tool for that job is `read_page`, which takes an input of type `BetaBrowserReadPageInput`. A reference it returns can then appear in an element target:

```json
{ "type": "ref", "ref": "ref_7" }
```